Understanding what causes disease, and turning that knowledge into new medicines, is what a group of scientists in Sydney is trying to do with Claude. Anthropic presents their work as an ongoing attempt under the title "How AI is being used in medical research." The scientists are based at the Garvan Institute of Medical Research.